**ES256 and RS256 for sign-in with Claude ID tokens**

ES256 is the default signing algorithm for ID tokens, the signed JWTs that identify a person, in signing in with Claude (a beta service on Claude Platform). RS256 is used when the app has been switched to it in the Claude Console. Both appear in the discovery document at `https://identity.anthropic.com/users/.well-known/openid-configuration`, under `id_token_signing_alg_values_supported`. An app should still accept only the algorithm that it is set to, with one exception: during a switch.